**Worked example: a landlord asks about unpaid rent**

Suppose a landlord rents out a flat in Spain and has added the ARAG Spain Insurance Products connector to Claude from the Claude marketplace. The landlord fits the audience for ARAG Home Rental, the product for landlords of residential properties in Spain that the connector supports at launch. Other ARAG products may follow in future phases, according to the listing.

1. **The question.** Writing in Catalan, the landlord asks in ordinary words what happens if a tenant stops paying. Questions on legal disputes, damage caused by tenants or other worries about renting out a home are equally in scope. Catalan is one of three languages in which the approved product sources exist, alongside Spanish and English. Other compatible languages may be supported, on the condition that responses stay grounded in ARAG-approved documentation.
2. **The explanation.** The connector can describe the protection that is available.
3. **The suitability check.** It can then ask the minimum questions needed to check initial suitability, and the landlord can review the answers given.
4. **The price.** Using the rental and property details supplied, the connector can request an indicative annual price.
5. **The handover.** When the landlord asks to buy, the connector cannot complete the sale. It does not issue policies, take payments, submit applications or leads, or confirm that the insurance has been accepted, and it does not manage claims either. A user who wants to continue the purchase or learn more receives approved contact details and opening hours for ARAG Direct Sales.